Last spring, a tooling manager at a nonprofit wrote fallback Claude Code rules for staff who aren't in any of the ranked team groups. The rules are now out of date, and he hasn't decided whether to rewrite them or remove them entirely.

Either choice goes through the same beta endpoint of the Claude API, Update RBAC Group Default Claude Code Managed Settings:

```
POST /v1/organizations/claude_code/managed_settings/rbac_group_default
```

This call sets or replaces the default Claude Code managed settings, or clears them with `null`. To rewrite, he posts the new settings, which replace the old ones. To remove, he still uses POST and sends `null` in place of settings.

The defaults are what members receive in `rbac_groups` mode when they belong to no RBAC Group in `rbac_group_order`, the organization's ordering of member groups. A GET on the same path retrieves the current defaults, so he can review them first.